Enterprise Data Controls covers two choices on Anthropic managed, the default option for Claude's most capable models. One is review: Safety Cases, the cases flagged by automated safety monitoring, go to a small, specialized team at Anthropic or to your team. The other is the key, which is either Anthropic-managed or yours. Enterprise Frontier Safeguards (EFS), the beta Zero Data Retention offering, also accepts either key for encrypting Sealed Safety Data (prompts, responses, and model reasoning), and there your own key is the recommended one.